**Q: Legacy services pinned to Claude 4.x models. Which IDs work with a raw JSON schema in `output_config.format`?**

Six Claude 4-generation models support structured outputs with a raw schema, the feature that makes the response follow a JSON schema you send:

- Opus: `claude-opus-4-8`, `claude-opus-4-7`, `claude-opus-4-6`, `claude-opus-4-5-20251101`
- Sonnet: `claude-sonnet-4-6`
- Haiku: `claude-haiku-4-5-20251001`

Two of these IDs carry a date suffix: the Opus 4.5 entry ends in `-20251101` and the Haiku 4.5 entry ends in `-20251001`. Compare each service's pinned ID with these six. Newer models, such as `claude-opus-5-6`, support the feature as well.